**Design note: a review queue for spend limit increase requests**

This internal tool lets admins of a Claude Enterprise organization work through members' requests for higher caps, using the Spend Limits API over raw HTTP.

*Intake.* The tool has no submission form. Increase requests cannot be created through the API. Members raise them by clicking **Request more usage** in claude.ai, and the queue reads what exists.

*Fetching.* The queue calls `GET /v1/organizations/spend_limit_increase_requests`. Pagination uses an opaque cursor: the first response gives at most `limit` rows plus `next_page`. The tool sends that value back untouched in `page`, and stops when `next_page` comes back `null`.

*Changing filters.* Admins can switch the status or member filter in the interface. Because a cursor is bound to the filters that produced it, any change to `status[]` or `actor_ids[]` clears the stored cursor and restarts from page one. Reusing it would return a 400 reading "cursor does not match current query parameters". The filters `user_ids[]` and `period[]` are bound in the same way.

*Showing context.* Pending requests usually include a live `spend_summary` with the member's effective limit and period-to-date spend. The card must also render without it, since the value might be `null` when it could not be computed. History views never show it, because approved and denied requests always have `spend_summary` set to `null`.

*Resolving.* The Approve button calls `POST /v1/organizations/spend_limit_increase_requests/{id}/approve`. Calling `POST /v1/organizations/spend_limits` would write the same per-user row, but it would not transition the pending request.

*Request budget.* Polling and approvals share one allowance of 60 requests per minute per organization across all eight endpoints, and excess calls get 429 Too Many Requests.